Owen's inbox agent prompts a model every half minute to run a "check mail" tool, and most runs find nothing. He wants the model involved only when a message has arrived.

Poll-based delivery in the MCP Events extension (SEP-3415, Final, created 2026-10-05) fits, provided that the event type lists `"poll"` among its `delivery` modes. Polling is a protocol-level operation, not an LLM tool call. The client SDK calls `events/poll` with the event name, arguments and cursor:

```jsonc
{
  "name": "email.received",
  "arguments": { "from": "*@anthropic.com" },
  "cursor": null, // null = start from now
}
```

The server answers with `{events[], cursor, truncated, hasMore, nextPollMs}`. The SDK passes the returned cursor on the next poll and waits `nextPollMs`, the interval that the server recommends. When `hasMore` is `true`, it SHOULD poll again immediately. The LLM is invoked only when `events[]` is non-empty.